**`inferenceGatewayAutoModeServerChecks`**

`inferenceGatewayAutoModeServerChecks` is the setting to turn off, followed by a restart, only if messages fail on a gateway. It relates to a change in Claude Desktop v19.28495.1 (2026-12-15) for third-party (3P) deployments. In Manual mode in the Claude tab, on a gateway or an Anthropic API key, the provider became able to check shell commands even with Auto mode off. Flagged commands don't run. Requests include details such as folder paths and a user name.